# Support thread: "My Git-synced plugin looks wrong in the API"

*An internal help-desk exchange about the Plugins API for Claude Enterprise organizations.*

**Author:** Our plugin is synchronized from Git. The API reports a different display name from the one in my `plugin.json`, `created_by` is empty, and `manifest_version` is `null`. Did the sync break?

**Admin:** All three can be normal. A Git-synchronized plugin has an entry in `marketplace.json`, the file listing the marketplace's plugins. That entry determines `name` and is allowed to supply `displayName`, `description`, and `version` too, so API values need not equal your manifest.

**Author:** And the creator?

**Admin:** `created_by` is `null` whenever no creator was recorded, and Git-synchronized plugins are one such case. You would see `api_actor` with an `api_key_id` for an API key, or `user_actor` with a `user_id` and a possibly `null` `email_address` for someone in claude.ai. Further actor types might appear.

**Author:** We declared the version as `"latest"`.

**Admin:** That explains it. After one leading `v` or `V` is dropped (`"v1.4.0"` gives `"1.4.0"`), the rest must begin with a digit. You also get `null` beyond 64 characters, for characters outside ASCII letters, digits, `.`, `+`, and `-`, or when no version was declared or recorded. No upload is refused because of `version`, and the value is not unique.

**Author:** The description is far longer than mine as well.

**Admin:** It may be the complete description of one of your skills, which can exceed the 500 characters permitted in an uploaded manifest.

**Author:** One more: a second plugin has my plugin's name.

**Admin:** Names are unique per marketplace only, so compare `marketplace_id` (prefix `marketplace_`). Check `owner` too: `{"type": "organization"}` is ours, with a fixed name, and `{"type": "user", "user_id": "user_..."}` is a member's personal plugin, which they can rename in claude.ai.